Before a museum audio-guide app ships its model picker, the developer wants a "one version back" option for each family, so that curators can keep the model they wrote their tour scripts with. He guesses the identifiers by lowering each current version number, and he isn't sure the guesses are right.

The Claude API has one previous model in each of the Opus, Sonnet and Haiku families, and the IDs don't all follow the same pattern:

* The previous Opus model is Claude Opus 5.5, `claude-opus-5-5`.
* The previous Sonnet model is Claude Sonnet 5.5, `claude-sonnet-5-5`.
* The previous Haiku model is Claude Haiku 4.5, `claude-haiku-4-5-20251001`.

The Haiku entry is the one that guessing gets wrong. The model before Claude Haiku 5.5 is version 4.5, and its ID ends with a date. Each ID goes, exactly as written, in the request's `model` field.